**`save_tokens()` and `load_tokens()` are stubs**

These two functions in Anthropic's Python refresh sample for Linked billing (Claude Platform OAuth, beta) connect it to your secret store, and you write their bodies.

```python
def load_tokens(connection_id: str) -> ConnectionTokens:
    """Reads the connection's newest tokens from your secret store."""
    raise NotImplementedError("Read the tokens from your secret store.")


def save_tokens(connection_id: str, tokens: ConnectionTokens) -> None:
    """Writes the connection's newest tokens to your secret store."""
    raise NotImplementedError("Write the tokens to your secret store.")
```

Three more jobs are yours: a lock shared by all replicas, since the sample's lock doesn't reach the others; waiting and resending after a `429` or `503` refusal, which the sample reports as an error; and pausing other customers' refreshes on every replica after a lost refresh.